The chief of staff at a hotel group prepares a board packet each quarter and needs a copy of a dashboard that lives in Omni. He does his drafting in Claude and wonders whether anything there deals with downloading a dashboard.

Omni Analytics does include such tools. It is a plugin in the Claude marketplace for asking business questions through Omni's semantic model, and it also supports building dashboards. Three of its 24 listed tools concern dashboard downloads. In the order the listing gives them, they are `startDashboardDownload`, `checkDashboardDownload` and `fetchDashboardDownload`. All three names end in the same words and differ in the opening verb: start, check and fetch. The marketplace page gives only these names, with no description of each tool. The chief of staff can add the plugin with the page's "Add to Claude" link.